On an operations page that Hannah is building, each row needs two buttons: one to call the item off and one to file it away. The rows come from Claude Platform's beta /v1/dreams endpoint, and her first instinct was to send a DELETE request for both buttons.

The Anthropic TypeScript SDK gives each action its own method on the beta Dreams resource, and both are POST requests. To call a dream off, she uses `client.beta.dreams.cancel(dreamID, { ...params })`, which posts to /v1/dreams/{dream_id}/cancel. To file one away, she uses `client.beta.dreams.archive(dreamID, { ...params })`, which posts to /v1/dreams/{dream_id}/archive. The dream's ID comes first in both, and each returns a `BetaDream`, so one handler type serves the two buttons.

```ts
// client: the SDK client; params: each call's request parameters
const cancelled = await client.beta.dreams.cancel(dreamID, { ...params });
const archived = await client.beta.dreams.archive(dreamID, { ...params });
```